Halfway through a long funding proposal, a grant writing tool on Claude Opus 5 gets a refusal, after server tools have already run. The tool's habit is to discard the half-written text and have a second model start over.

Continuing controls spend better when it is possible. Under fallback credit, a Claude Platform beta that needs the header `fallback-credit-2026-07-01` on the refused request, the retry redeems the refusal's credit token on a fallback model, and the developer can send the partial response back with it. That partial text is billed as normal input, with no cache discount. In return, the fallback model writes only the rest of the answer, and server tools that finished aren't billed again. The tokens that the refused request read from its cache are still billed at the fallback model's cache read price. The tools' original run isn't refunded.